`claude_skill_created`, `claude_skill_deleted`, `claude_skill_enabled`, `claude_skill_disabled`, `claude_skill_replaced` and `claude_skill_security_scan_completed` are skill activity types in the Claude Compliance API feed at `GET /v1/compliance/activities`. In that order, they record a skill being created, deleted, enabled, disabled, replaced and scanned for security. Each has `skill_id` and `skill_name`, optional strings that can be null. One exception covers all six: for a skill that works as a plugin, the feed records a `claude_plugin_*` activity in place of the skill activity.